Hannah keeps a shared library in a folder next to her app. She starts Claude in a separate git checkout and passes the library as a relative path:

```bash
claude --worktree --add-dir ../shared-lib
```

She wants sandboxed shell commands to reach the real library.

Claude Code 2.1.327 (November 17, 2026) changed this case. With `--worktree` and a relative `--add-dir` beside the launch folder, the Bash sandbox now gets that folder, not one beside the worktree. Hannah's `../shared-lib` means the folder next to where she launched.

Paths above the launch folder were handled differently. Some `--worktree` starts with a relative `--add-dir` above the launch folder, such as `..`, were changed to give the Bash sandbox, and a `--bg` background session, only the worktree. Hannah should name the sibling folder itself instead of passing `..`.